**Our Claude Managed Agents job has exactly one output: a pull request. Is a normal chat message the right way to start it?**

There is a better fit. When a session exists to produce one deliverable that can be checked, whether a PR, a report or another artifact, the default kickoff is a `user.define_outcome` event. You describe the deliverable and supply a rubric, a text list of criteria. The harness grades each iteration against that rubric, and the agent revises until the work passes.

`user.define_outcome` takes the place of `user.message` as the opening event. Pick one of the two for the kickoff and never send both. In the TypeScript SDK, either event goes through `client.beta.sessions.events.send(session.id, { events: [...] })`.